On a Monday morning, a developer supporting an investigations unit finds that one state's manual failed to download. He needs a first step and a way to keep the fix.

For the fraud-detection skill in Anthropic's `anthropics/healthcare` repository, REFERENCE-DATA.md gives a procedure for a failed state Medicaid policy fetch. Each state has a config, `state-policy/<st>.json`, and its `index` URL usually still resolves even when document links have broken. He opens that URL in Chrome with `mcp__claude-in-chrome__navigate` and reads the page with `get_page_text`. The config's `siteArchitecture` field tells him what to expect, for example a postback portal that needs `form_input` and a click, or HTML-only rules with no PDFs.

Once he has found the document's current address, he updates `state-policy/<st>.json` in place, entering the new `docs[].url` and bumping `lastVerified`.